A community theatre sends separate mailings to season subscribers, volunteers and donors. Its box-office manager, Callum, is starting a youth programme and needs a new mailing group for parents. He also wants to see which groups a given person already belongs to.

The ActiveCampaign connector, listed in the Claude marketplace, includes six tools for lists, the mailing groups Callum has in mind:

```
list_lists
get_list
get_contact_list_memberships
create_list
update_list
add_contact_to_list
```

His two needs line up with particular names. The parents' group points to `create_list` and then `add_contact_to_list`, and the question about one person's groups points to `get_contact_list_memberships`. The remaining three, `list_lists`, `get_list` and `update_list`, complete the set of list tools shown on the connector's marketplace page.